After twenty minutes with Claude, a restaurant manager has worked out next month's kitchen schedule. She needs her staff to see it today and would like to avoid copying it into another app.

With the Jetpost plugin from the Claude marketplace, she can send it from the conversation. Jetpost's listing calls it a shared inbox for a user, their team and their AI, and it lets a user send a note, update or summary to one teammate or the whole team without leaving the chat. The message lands in the recipients' Jetpost inbox, and they are notified. The manager can therefore address the schedule to her sous chef alone or to everyone at once. For the whole team, the listing's example prompt fits as written: "Send this plan to my team on Jetpost."